**The Claude Tag Snowflake connector in new and existing threads**

A newly added Snowflake connector reaches Claude Tag threads in two ways, depending on when the thread started. New threads pick up the connector on their own. In an existing thread, the user needs to ask Claude to use the service by name, which here means mentioning Snowflake. Both cases assume a channel where the connector is on.